# Anatomy of a project activity row

A Claude Enterprise organization that calls the Claude API's Get Chat Project Usage endpoint (`GET /v1/organizations/analytics/apps/chat/projects`) receives, on success, a JSON object made of `data` and `next_page`. The rows live in the `data` array, while `next_page` holds the cursor for further results. An ungrouped row has this shape, shown with placeholder values:

```json
{
  "created_at": "2019-12-27T18:11:19.117Z",
  "created_by": {
    "id": "id",
    "email_address": "email_address",
    "type": "user"
  },
  "distinct_conversation_count": 0,
  "distinct_user_count": 0,
  "message_count": 0,
  "project_id": "project_id",
  "project_name": "project_name"
}
```

The fields fall into three families. Identity comes from `project_id`, a tagged identifier of the form `claude_proj_...`, and from `project_name`.

Activity comes from three counters. `message_count` is the number of messages sent in the project on the requested day, `distinct_user_count` is the number of different users who used it, and `distinct_conversation_count` is the number of distinct conversations. The last of these is null on aggregated rows where a distinct count cannot be computed.

Origin comes from two fields that can both be null. `created_at` records when the project was created, as an RFC 3339 timestamp like the one above, and it is null for a project that was deleted before attribution was recorded. `created_by` describes the creator as an object with a tagged user `id`, an `email_address` and a `type` that always equals `"user"`. It is null in that same deletion case and also in a second one, when the creator's account no longer exists.